**Q: Do I submit Claude batch requests one by one, or all at once? Anthropic Rust SDK.**

All at once. Gather your `BatchCreateRequest` values into a collection, such as an array, and pass it to `create` on the Message Batches handle:

```rust
let requests = [("request-1", "Summarize Hamlet"), ("request-2", "Summarize Macbeth")].map(|(id, prompt)| {
    let params = BatchCreateRequestParams::builder()
        .model("claude-opus-5-6")
        .messages([MessageParam::user(prompt)])
        .max_tokens(16000)
        .build();
    BatchCreateRequest::builder().custom_id(id).params(params).build()
});
let batches = client.messages().batches();
let batch = batches.create(requests).await?;
println!("Created {}", batch.id);
```

The call returns a batch object rather than Claude's answers. Store `batch.id` as soon as you have it, because a Message Batch can take up to 24 hours. You pass that same ID to `retrieve`, `results` and `cancel` later on.